Claude Models on Google Cloud comes in two variants, Anthropic managed and Google managed, and token counting is available on both. Token counting reports the number of input tokens in a message before the message goes to Claude. For each variant the feature is delivered through the Messages API, its status is "Available," and its model coverage is all models, matching what the Claude API offers.